The `resource.action` pattern describes how Zoom webhook events are named in the webhooks reference of the Zoom plugin, a partner-built Claude plugin in anthropics/knowledge-work-plugins. The part before the dot names the kind of thing involved, and the part after it names what happened. Four examples, one from each group in the reference:

```
meeting.started
recording.completed
user.created
webinar.ended
```